*From a chatty reviewer:* So I've been going line by line through an Agent Skill, ticking off each command as okay or not okay. Feels thorough, but am I missing a bigger picture?

**Answer:** Possibly, if you judge each command alone. Start with a complete inventory: list every bash command, file operation, and tool reference that the Skill instructs Claude to run. Then look at the list as a whole.

The enterprise review checklist singles out one pairing: a Skill that uses both file-read tools and network tools. When your inventory shows the two together, consider their combined risk, even if you approved each one separately. Finish this step before the Skill is deployed.